A student trying a two-agent demo watches the main agent's answer type itself out, while the second agent's feedback pops in all at once. She suspects her connection is lagging.

Nothing is broken. In Claude Managed Agents, streaming previews cover only two event types, and only on the session's primary thread: `agent.message`, which streams text deltas, and `agent.thinking`, which previews the start only. The stream request opts into them with:

```
?event_deltas[]=agent.message
&event_deltas[]=agent.thinking
```

Tool calls and subagent threads arrive as buffered events, meaning complete entries from the event log. In the road trip planner quickstart from anthropics/claude-quickstarts, the Plan reviewer agent runs in such a thread, so its critique of the planner's draft itinerary lands whole, not token by token.